`.claude/<plugin-name>.local.md` is the location and naming pattern for a Claude Code plugin settings file in the examples of the plugin-dev toolkit's plugin-settings skill. A plugin called my-plugin, for instance, uses `.claude/my-plugin.local.md`. The file has two parts: YAML frontmatter, placed between two `---` lines, carries the settings, and the markdown body below it carries notes or instructions written for people to read.

```markdown
---
enabled: true
mode: standard
---

# My Plugin Configuration

Plugin is active in standard mode.
```